**Five effort levels, from `low` to `max`**

Effort in the Claude API is picked from a list of names rather than given as a number. The scale starts at `low`, passes through `medium` and `high`, and ends with `xhigh` and `max`. The chosen string goes in the `effort` field of `output_config`, which in the TypeScript SDK is a property of the `client.messages.create` argument:

```typescript
output_config: { effort: "max" },
```